Taking attendance by hand distracts Yusuf, who teaches an evening language class online. He would like a list of who came in and when each person left. The Zoom plugin's meeting dashboard example (anthropics/knowledge-work-plugins) builds that list from two webhook events. On `meeting.participant_joined`, it adds the person:

```javascript
meeting.participants.push({
  ...payload.object.participant,
  status: 'in_meeting'
});
```

On `meeting.participant_left`, it finds the same person by `user_id` and updates the entry:

```javascript
const p = meeting.participants.find(
  p => p.user_id === payload.object.participant.user_id
);
if (p) {
  p.status = 'left';
  p.leave_time = payload.object.participant.leave_time;
}
```

The departing student stays in the list with the status `'left'` and a `leave_time`, so Yusuf still sees everyone who attended. If no stored participant has that `user_id`, the `if (p)` check skips the update.